**Q: Surely a bigger Claude model or higher effort costs more, so I can cross those off my latency search without running them?**

Let them run briefly first. A larger Claude model or a higher effort level does count as a paid lever, meaning a latency change treated as costing extra. Its cost per task, however, is known only once it has run.

For that reason a measured latency search, the staged comparison of latency changes on an eval, includes it in the sweep of model, effort and thinking. The sweep gives it the quick first pass, which uses a subset of the eval's tasks, and judges it on the cost measured there.